**Making deleted remote branches show as [gone]**

A local git branch appears with the [gone] status only once it has been deleted from the remote. If no branch carries that status, the recommended step is to refresh remote tracking:

```bash
git fetch --prune
```

The advice comes from the troubleshooting part of the README for Anthropic's Commit Commands Plugin. It applies to the plugin's `/clean_gone` slash command, which relies on the [gone] mark to decide which local branches, and which worktrees associated with them, to remove.